An app that needs cloud recording, joining by phone audio or live translations in Zoom's pre-built video chat UI must be on a paid plan. Those features map to the Video SDK UI Toolkit components `recording`, `phone` and `caption`, in that order. Of the 18 components in the table kept by the Zoom plugin in Anthropic's knowledge-work-plugins repository, only these three carry the paid-plan requirement.